A museum's collections assistant runs on self-hosted Claude Managed Agents on Kubernetes. Its maintainer has an encrypted backup plus its key and wants to see it load while the live deployment continues serving curators.

She loads it into a second database. Connected to the `postgres` database as a database administrator, she creates it, using the database and role names from her connection string:

```sql
CREATE DATABASE <database>_restored OWNER <role>;
```

Then she decrypts and loads the backup, substituting her own backup and key paths:

```bash
age -d -i cma-backup.agekey cma_server-<old-version>.dump.age \
  | PGSSLMODE=require pg_restore -d '<connection-string-for-restored-database>' --no-owner --exit-on-error
```

Her `pg_restore` must match the database server's major version. The connection string must name `<database>_restored` instead of the live database, and it omits the password because the command prompts for one. An error-free load means that the backup passes.